"Third way engineering" is Rocket Money's name for its philosophy of building agents such as Rowan, its Claude-based assistant. Aaron Dignan, VP of Product & AI, told Anthropic that most people are either "agent-pilled" or programmatically stuck in the past, and that neither is right. The third way lets the agent do only the job it needs to do, which Dignan defined as fixing the programmatic part when it breaks.